**Q: Two small things about the Claude Code interface. My terminal flips between dark and light, and I keep changing the theme by hand. Also, how do I see which skills are the biggest?**

Claude Code 2.1.111 (April 16, 2026) addressed both. For the colors, run `/theme` and select "Auto (match terminal)". That option, added in this release, matches your terminal's dark or light mode.

For skill size, open the `/skills` menu and press `t`. The release gave that menu a sort by estimated token count, and `t` toggles it. The counts are estimates of each skill's size in tokens.